**The device's copy of a session resumed from an SSH host**

The copy that Claude Desktop makes when `/resume` picks up a Claude Code session from a Linux or macOS SSH host follows the host's file. Whatever someone later adds to that conversation in a terminal reaches the device too, unchecked. Other Claude Code sessions on the device, whether in Claude Desktop or in a terminal, can read the copy under any provider or sign-in that they use, so the conversation can leave Amazon Bedrock. Resuming this way works on Amazon Bedrock with Claude Desktop 6.28899.6 or later.